**Q: A teammate changed one of our vaults on Claude Platform on AWS and I'm digging through CloudTrail Data events for it. Wrong place?**

Wrong place, yes. Every Claude Managed Agents vault route, including the credential routes under `/v1/vaults/{id}/credentials`, is logged as a CloudTrail Management event. The top-level vault routes correspond to these AWS IAM actions, each with the `aws-external-anthropic` prefix:

- `CreateVault`: `POST /v1/vaults`
- `ListVaults`: `GET /v1/vaults`
- `GetVault`: `GET /v1/vaults/{id}`
- `UpdateVault`: `POST /v1/vaults/{id}`
- `ArchiveVault`: `POST /v1/vaults/{id}/archive`
- `DeleteVault`: `DELETE /v1/vaults/{id}`

An edit to the vault itself is authorized by `UpdateVault`, while archiving and deleting each have a dedicated action.